Travel alerts set through Claude are not fixed once created. A user can adjust an alert's price bar, switch its notification channel, or stop it, and can ask for a rundown of everything being tracked whenever they like. A trip can be passed to someone else as a link. These controls come with the SlickTrip plugin from the Claude marketplace.